# Per-Engagement State in a Zoom Contact Center Web App

The Zoom plugin is a partner-built Claude plugin in the anthropics/knowledge-work-plugins GitHub repository, meant for planning, building and debugging Zoom integrations. Its contact-center skill carries a web example titled "Engagement-Aware State", stored at `skills/contact-center/web/examples/app-context-and-state.md`. The example shows a Zoom Contact Center web app that keeps separate state for each engagement, where an engagement is identified by its engagement ID.

Setup begins by configuring the SDK at version `"0.16.0"` with five declared capabilities:

```javascript
await zoomSdk.config({
  version: "0.16.0",
  capabilities: [
    "getRunningContext",
    "getEngagementContext",
    "getEngagementStatus",
    "onEngagementContextChange",
    "onEngagementStatusChange",
  ],
});
```

State lives in a JavaScript `Map` keyed by engagement ID, and a separate variable records which engagement is active. The helper `ensureState` creates a default entry of empty notes and an empty form draft only when the ID has no entry yet, so an existing entry is returned untouched.

```javascript
const stateByEngagement = new Map();
let currentEngagementId = "";

function ensureState(id) {
  if (!stateByEngagement.has(id)) {
    stateByEngagement.set(id, { notes: "", formDraft: {} });
  }
  return stateByEngagement.get(id);
}
```

At startup the app calls an async function named `hydrate()`, which loads the initial data. It requests the engagement context and the engagement status in parallel through `Promise.all`, sets the current ID, ensures state exists when there is an ID, and renders with the status.

```javascript
async function hydrate() {
  const [ctx, status] = await Promise.all([
    zoomSdk.callZoomApi("getEngagementContext"),
    zoomSdk.callZoomApi("getEngagementStatus"),
  ]);
  currentEngagementId = ctx?.engagementContext?.engagementId || "";
  if (currentEngagementId) ensureState(currentEngagementId);
  render(currentEngagementId, status?.engagementStatus?.state);
}
```

The example calls `render` without defining it.